A manufacturing group's security engineer inherits an audit collector for Claude Enterprise. The group has several organizations linked under one parent organization, and the collector's Enterprise Admin API key holds `read:org_audit` and reaches all of them. Unsure what that covers, he is about to request extra keys for each plant's activity records and plugin lists.

The existing key handles both. A key with `read:org_audit`, the read-only scope for security audits, that reaches all linked organizations can read the Compliance API of every linked organization. It can also read the Plugins API of any linked organization that has access to that API, so a plant without Plugins API access is left out of the plugin inventory.

A replacement key would behave differently: a new key with `read:org_audit` reaches only the organization it is created in, and only the primary owner can create one.